An access token tied to one specific agent is possible when that agent runs in Claude Managed Agents and calls your MCP server. Your OAuth authorization server receives a signed, short-lived JWT from Anthropic, reads from it which agent is calling and which organization runs it, verifies it, and issues the token. That JWT is called a workload authorization grant. Support for it is in beta and offered by request, and the setup falls to the team that runs both servers.